Overnight, a stock-photo library captions its new uploads in bulk with Claude Sonnet 4.6. One agency partner prefers US processing and the others have no preference. The developer is about to mark the entire nightly job US-only, since splitting it into two submissions seems tedious.

Neither step is needed. The Claude Batch API supports `inference_geo`, the parameter that controls where model inference runs, and each request in a batch can carry its own value. A single batch can hold that agency's captions with `"us"` and everyone else's with `"global"`.

Mixing also keeps the bill down: on Claude 4.6 and later models, `"us"` is priced at 1.1x the standard rate and `"global"` at standard pricing. Models older than Claude 4.6 don't support the parameter, and requests that include it return a 400 error.